# Troubleshooting: the request was refused and no fallback answered

This entry covers server-side fallback, the Claude API beta (header `server-side-fallback-2026-07-01`) that retries refused requests on another model. Work through these causes.

**The request has the header but no `fallbacks` field.** Sending the beta isn't enough. The field must be present, and the trigger must be a safety classifier refusal, since nothing else starts a fallback.

**The refused call came from inside a tool.** `fallbacks` applies to the one request that carries it. Model calls made by your tools don't inherit it.

**Default routing had nowhere to go.** With `"default"`, the refusal remains when its category lacks a recommended model or is excluded from server-side fallback. It also remains when every candidate was a model that you can't access, because those are removed silently. A requested model with no fallback models runs alone.

**A fallback ran and declined.** Default routing stops after one level, so the refusal you see may come from the second model.

**The request includes a schema.** The structured outputs format carries over, and a request with a schema might get no fallback. For a list, the API validates the request against each named model up front and requires it to be valid as a direct request to each, with settings resolved. It can nevertheless accept a schema that a fallback model can't have enforced. That model and all later entries are then not attempted, and the refusal is returned.

**The request resumed an earlier one.** With Resumable Messages, resuming after `max_tokens` or after the server timeout rules out a fallback. Where a fallback does run, the new model begins the interrupted text over.